Chatting on claude.ai, the owner of a kayak-rental business gets safety briefings in her preferred format, thanks to a zip file she uploaded. Her developer calls the Claude API from the booking site and finds no trace of that upload.

The zip file is a custom Agent Skill, and custom Skills do not sync across surfaces. One uploaded to claude.ai must be uploaded separately to the API, and one uploaded through the API is not available on claude.ai. Using it in both places takes two uploads, each managed separately.

The developer uploads the Skill through the Skills API (`/v1/skills` endpoints). In Messages API requests he then lists its `type` and `skill_id` in `container.skills` and includes the code execution tool. On the Claude API, sharing is workspace-wide, so all members of his workspace can access the uploaded Skill.